**People in one of our Slack channels keep changing how Claude behaves. What are ordinary members allowed to change, and what stops it?**

The control is the scope's **Channel member edits** setting in Claude Tag. Unless it is **Block**, a channel member can change the channel's **How Claude participates** setting and set channel instructions from the **Configure** link in a Claude reply. Setting the channel's default model by asking Claude in a thread is open to Owners, channel managers, and members alike, again unless the setting is **Block**.

Blocking doesn't lock out channel managers entirely. In their assigned channels they can still edit channel instructions and change **How Claude participates**.